PowerPoint refuses to open a file that a developer at a conference-organizing company just downloaded. His tool fetches attachments that staff uploaded to claude.ai chats and saves each response under the original filename. Opened in a text editor, the "deck" turns out to be plain words from the slides.

The tool calls the file content endpoint of the Compliance API on Claude Platform, which serves Claude Enterprise data. For some uploads, including some Word, PowerPoint and PDF files, claude.ai stores the chat attachment as extracted text. In those cases the endpoint returns the extracted text, and the original file is not available through the Compliance API.

This affects some uploads of those types, not all of them. The tool should not assume that the content matches the filename's extension. It can save extracted text as text, and the original deck must come from wherever staff keep it.